**The 7-day security deadline for MCP SDKs**

Seven days is the time allowed for addressing a security issue in a Model Context Protocol (MCP) SDK classified as Tier 1, meaning fully supported. The deadline was written for that tier specifically. Following security best practices was encouraged across Tier 1, Tier 2 and Tier 3 alike, and security validation was made part of the conformance tests used to assess SDKs. All of these provisions come from SEP-1730, the SDKs Tiering System proposal created on 2025-10-29.